A data engineer named Oskar lets an AI assistant start warehouse exports through a Model Context Protocol (MCP) server. The exports run for a long time, and sometimes they need an answer from someone halfway through. He has been returning a made-up job number and writing a second function to check on it.

The MCP Tasks extension is designed for this case. It provides asynchronous execution of long-running operations, with polling to check on the work, mid-flight input while the operation is underway, and durable handles for referring to it. Tasks is an extension, not part of the core protocol, so it is opt-in and requires explicit support from both client and server. Under specification version 2026-07-28, Oskar's server declares the capability in its `server/discover` result, and the client declares it on each request.